# Retrospective: The Average That Hid a Workload

*An illustrative case for developers reducing Claude API spend.*

**What happened.** A team ran a customer-facing chat and a nightly classification job through the Claude API with a single key. To get a starting figure, an engineer summed the cost of every logged `usage` object and divided by the number of requests. The team then lowered effort on both workloads because its eval still passed.

**First error: the unit.** Spend on the Claude API is judged by cost per completed task. Logged `usage` objects therefore have to be rolled up per task rather than per request. One chat conversation spanned many requests, so the per-request average said little about what finishing a conversation cost.

**Second error: the blend.** The shared key did not make the two workloads one. An interactive path and a nightly job are distinct traffic classes, and a cost-per-task figure mixed across classes means nothing. Each class should have had its own cost profile, its own ranking of levers, and its own validation.

**Third error: borrowed evidence.** Effort is a tradeoff lever, along with budgets, model choice and multi-model architectures; all four exchange cost for intelligence. The team's eval exercised only the chat path, and an eval validates only the class it covers. The effort change on the nightly job should have carried the label "needs an eval before applying". An engineer had read through some nightly outputs by hand, but that did not fill the gap: manual review can gate free wins, such as prompt caching, and can never clear a tradeoff.

**Corrections.** The team recomputed two per-task baselines, one per class, and reverted the nightly effort change until an eval covered that path.